**Requesting maximum output when the input size is unknown**

With a large input that fills most of the context window, you may not know how many output tokens remain. The Claude Messages API lets you set a high `max_tokens` anyway. If the window fills first, you get a valid but limited response. On Claude 4.5 and later models (earlier ones require a beta header), the stop reason is `model_context_window_exceeded`, as checked in this Anthropic Python SDK example:

```python
client = anthropic.Anthropic()
response = client.beta.messages.create(
    model="claude-opus-5-6",
    max_tokens=20000,
    messages=[
        {"role": "user", "content": "Large input that uses most of context window..."}
    ],
)

if response.stop_reason == "model_context_window_exceeded":
    print("Response reached model's context window limit")
```